Autocomplete for @-references in Claude Code opens when you type `@` and then press Tab. It shows every file in reach. An @-reference is the `@` character followed by a path, such as `@src/components/Button.tsx`, and it makes Claude pull that file directly into context so that its contents don't have to be pasted into the prompt.